# Worked Example: Two Developers Select Yes in Claude Code

Mira uses Claude Code through Anthropic's first-party API. Tomas uses it through Amazon Bedrock. Both rate a session and then see an optional second question: "Can Anthropic look at your session transcript to help us improve Claude Code?". The choices are Yes, No, and Don't ask again. No would decline without sending anything, and Don't ask again would also stop the question in later sessions. Both pick Yes, the only answer that can trigger an upload.

**Mira's session.** Her conversation transcript, the transcripts of any subagents, and the raw session log file from disk are uploaded to Anthropic. Known API key and token patterns are redacted beforehand. The source code and file contents in the conversation are sent unchanged. Anthropic retains the upload for up to 6 months.

**Tomas's session.** The same payload is written to an archive under `~/.claude/feedback-bundles/` and is not uploaded. Nothing leaves his computer until he forwards the file. Google Cloud's Agent Platform, Microsoft Foundry, and signed-in Claude apps gateway sessions work the same way.

**Training.** Both work under commercial terms, which cover the API, third-party platforms, Team and Enterprise plans, and Claude Gov. Anthropic does not train generative models on their Claude Code prompts or code unless the customer has chosen to provide data for model improvement. An admin in Mira's organization could make that choice by expressly opting in to the Development Partner Program, after which Anthropic may train on the materials provided. Tomas's organization cannot use the program on Bedrock, because it is limited to the first-party API and excludes Amazon Bedrock and Google Cloud's Agent Platform.